**The Outreach Email in Common Room's compose-outreach Skill**

Common Room is a partner-built plugin in Anthropic's knowledge-work-plugins GitHub repository. Its compose-outreach skill includes an outreach formats guide that covers three channels: email, call scripts and LinkedIn messages. The email guidelines define four components and a strict length limit.

Each email is built around a hook, meaning the specific signal about the prospect that prompted the message. The plugin's README describes its signal data as 1st-party product signals, 2nd-party community signals and 3rd-party intent signals, along with research from RoomieAI and Spark.

The subject line runs 4-8 words. It should be specific and curiosity-inducing, and it should reference the hook directly. The opening then acknowledges the signal, beginning with "You", "Your team", "Saw that" or "Noticed" and not with "I". Next comes the Value Bridge, the guide's name for 1-2 concrete sentences that link the prospect's signal to something the sender can help with. The email ends on the ask, which is one specific, low-friction next step. The whole message is 3-5 sentences at most, with no paragraphs.

The guide's own example, with placeholders in brackets, shows the parts in order:

> Subject: Question about your [feature] usage
>
> Noticed your team has been deep in [feature] recently — you've hit [usage metric] in the last two weeks. That usually means teams are running into [common blocker] around this stage. Happy to walk through how [similar company] handled it if useful. 15 minutes this week?

The first sentence starts with "Noticed" and names the usage signal. The two middle sentences tie that usage to a likely blocker and offer help. The closing question is the only request, and the body totals four sentences.